**Must I fetch session metadata separately when pulling messages?**

*Trying to cut requests. I want product and workspace alongside each local transcript from the Claude Compliance API.*

Mostly no. The local session messages endpoint (Claude Enterprise only) returns three top-level fields: `session`, `data` (the messages), and `next_page` (the cursor). The `session` envelope already holds the metadata:

```json
{
  "type": "compliance_local_session",
  "id": "clls_01HxKpLmNoPqRsTuVwXyZaBc",
  "organization_uuid": "9a1e0000-0000-0000-0000-000000000000",
  "workspace_id": "wrkspc_01SvYKoWVRVHoEbwESNvzYdR",
  "user": {"id": "user_01GpKpLmNoPqRsTuVwXyZaBc", "email_address": null},
  "product_surface": "cowork",
  "created_at": "2026-07-09T14:02:11Z",
  "updated_at": "2026-07-09T14:02:38Z",
  "tags": {"cost_code": "CC-4410"}
}
```

`product_surface` identifies the product, and `workspace_id` is `null` when the session had no workspace. The one gap is email: `user.email_address` is always `null` on this endpoint, so that value needs the list or retrieve endpoint.